Checking how many tokens "Hello, world" takes for `claude-opus-5-5` on the Google managed Google Cloud platform is a single shell command. The body carries three fields: the API version, the model ID and the messages. Two headers go with it, one for the JSON content type and one for a gcloud access token. The beta token counting call targets `count-tokens:rawPredict`:

```bash
curl https://aiplatform.googleapis.com/v1/projects/$ANTHROPIC_VERTEX_PROJECT_ID/locations/global/publishers/anthropic/models/count-tokens:rawPredict \
    -H 'Content-Type: application/json' \
    -H "Authorization: Bearer $(gcloud auth application-default print-access-token)" \
    -d '{
          "anthropic_version": "2026-10-21",
          "model": "claude-opus-5-5",
          "messages": [{"content": "Hello, world", "role": "user"}]
        }'
```